**The `anthropic-version` header on List External Keys**

`anthropic-version` is an optional string header accepted by the Claude API's List External Keys endpoint, `GET /v1/organizations/external_keys`, which lists the external key configs in the caller's organization. The example requests for this endpoint set it to `2026-10-21`, and they use that same value for `api.anthropic.com`, for Claude Platform on AWS and for Google Cloud (Anthropic managed).

```
anthropic-version: 2026-10-21
```